**Starting a page of batches from a known ID**

Moving through a long list of Message Batches on the Claude API works with a cursor, meaning an object's ID that marks a position in the list. To fetch the results directly preceding that object, supply its ID in the `before_id` query parameter; for the results directly following it, use `after_id`. Neither is required by List Message Batches (`GET /v1/messages/batches` in the beta API reference).

```bash
curl "https://api.anthropic.com/v1/messages/batches?before_id=msgbatch_013Zva2CMHLNnXjNJJKqJ2EF" \
    -H 'anthropic-version: 2026-10-21' \
    -H "Authorization: Bearer $ANTHROPIC_API_KEY"
```